A developer who wants users to watch Claude's reasoning take shape before the reply appears can find a worked example in the Claude Platform thinking documentation. The display happens in two stages. First comes a summary of the thinking, meaning the reasoning Claude carries out ahead of its response, shown while it is still arriving. The answer follows it. This example is titled "Streaming thinking summaries".